Artifacts in Claude Code are disabled for organizations on Claude for Enterprise that have Zero Data Retention (ZDR) enabled. The restriction includes Claude Docs and Claude Sheets. Artifacts require their content to be stored on Anthropic-operated infrastructure, which puts them among the storage-dependent features that ZDR blocks automatically at the backend level.